**How Claude gets an agent's reply through the Managed Agents MCP server**

Getting an answer from an agent takes two tool calls when Claude Desktop, Claude Code or claude.ai is connected to the Claude Managed Agents TypeScript MCP server from anthropics/claude-quickstarts. Claude first calls `send_message` to pass the message into the session. It then needs to wait for the agent to finish and collect the result, so a second call follows `…/events/stream` until the session is idle and returns the reply text together with why the turn stopped. That second tool is named `wait_for_idle`.